Noor is a product designer sketching a results card for a research assistant. Each card should show a passage with its paper's title, authors and link, and she needs to know whether her team must collect those details separately.

Her team's prototype follows the Claude Cookbook tutorial "Claude RAG agents with LangChain v1" (March 14, 2024), whose dataset, `jamescalam/ai-arxiv2-chunks`, already carries them. Every record holds one piece of paper text in `chunk`, alongside fields such as `doi`, `chunk-id`, `id`, `title`, `summary`, `source`, `authors`, `categories`, `published` and `updated`. A record can be inspected in Python:

```python
from datasets import load_dataset
dataset = load_dataset("jamescalam/ai-arxiv2-chunks", split="train[:20000]")
dataset[1]
```

In the tutorial this returned the title "Foundations of Vector Retrieval", the author Sebastian Bruch, the `id` `2401.09350#1` and the `source` link `http://arxiv.org/pdf/2401.09350`. Some fields can be empty: `comment` and `journal_ref` were `None` in that record.